"Quote our rating definitions verbatim and never invent criteria" is the constraint in the Claude Cowork prompt for a /manager-review skill that tells Claude what it must not make up. It keeps the skill anchored to the document in the working folder, the local folder holding the performance framework and rating definitions. As a result, calibration compares like with like.